**Q: Does call order actually matter in the Zoom Video SDK? I've heard getting it wrong fails without any error.**

You heard right. The `build-zoom-video-sdk-app` skill in the Zoom plugin of Anthropic's knowledge-work-plugins repository says the SDK has a strict lifecycle and that violating it causes silent failures. The required order has five steps: create the client, initialize it, join the session, get the media stream, and then start media.

```javascript
const client = ZoomVideo.createClient();
await client.init('en-US', 'Global', { patchJsMedia: true });
await client.join(topic, signature, userName, password);
const stream = client.getMediaStream();
await stream.startVideo();
await stream.startAudio();
```

The stream in step four is available only after the join in step three.